# Decision Guide: Choosing Entity, Metric and Filters for a ShopCo Question

ShopCo is the fictional Snowflake-based retailer in the example output of `data-context-extractor`, a skill in the `data` plugin of Anthropic's anthropics/knowledge-work-plugins repository. The example skill supplies answers to three questions that come before writing a query.

**Which "customer" is meant?**
- A login account that can browse and save items is a User, found in `CORE.DIM_USERS` under `user_id`.
- A user with at least one purchase is a Customer, found in `CORE.DIM_CUSTOMERS` under `customer_id`. User to Customer is 1:1.
- A billing entity, which can have multiple users in B2B, is an Account, found in `CORE.DIM_ACCOUNTS` under `account_id`. Account to User is 1:many, joined on `account_id`.

**Which metric fits?**
- Top-line reporting calls for GMV (Gross Merchandise Value), the total order value before returns and discounts.
- Actual revenue calls for NMV (Net Merchandise Value), which subtracts returns and discounts from GMV.
- Value per order is AOV (Average Order Value): NMV over order count, leaving out $0 orders.
- Value per customer is LTV (Lifetime Value), a customer's total NMV since the first order.
- The cost of gaining customers is CAC (Customer Acquisition Cost): marketing spend over new customers, by cohort month.

**Which rows are excluded?** The example skill instructs that its standard filters always apply unless explicitly told otherwise. The first block removes test, internal and employee orders, and the second removes cancelled and fraudulent orders for revenue metrics.

```sql
-- Exclude test and internal orders
WHERE order_status != 'TEST'
  AND customer_type != 'INTERNAL'
  AND is_employee_order = FALSE

-- Exclude cancelled orders for revenue metrics
  AND order_status NOT IN ('CANCELLED', 'FRAUDULENT')
```